Insurance companies often require homeowners to trim the trees around their property to lower wildfire risk. Checking each home does not have to involve an inspector's visit, because satellite imagery can be analyzed for overhanging branches, tightly packed trees close to the house, and hard access for emergency services. Claude's vision feature can automate that analysis, as the fire risk assessment example in the Claude Academy course on Claude with Google Cloud's Vertex AI demonstrates.